**`sshHostAllowlist`: enabling SSH remote sessions**

`sshHostAllowlist` is the managed configuration key that turns on SSH remote sessions, Code sessions whose Claude Code engine runs on an SSH host, in Claude Desktop on third-party (3P), version 1.40609.0 or later. It should name only hosts that the administrator trusts. In the in-app configuration window, the key shows in the **Code surface** section while Code is enabled. Two steps come before setting it: confirming that the inference credential kind works on a remote host, and preparing hosts and devices. Devices need the OpenSSH client, and Windows devices have further requirements.